# Worked example: a check-in with Claude Code's agent view

A game developer returns from lunch and runs `claude agents` to open agent view, the research-preview screen for background Claude Code sessions. Three rows matter:

```text
  ∙ jump physics        Opened PR with collision fix      #2048  2h
  ∙ engine cleanup      Split refactor across branches    3 PRs  1h
  ✻ power-up design     double jump or wall climb?              40m
```

The text in the middle of each row is a summary from a Haiku-class model, meant to convey what a session is doing, needs or produced. She has opened no transcripts so far.

**Jump physics.** The number `#2048` is green, which for a GitHub pull request means that checks passed and no review is blocking. That is her cue to review and merge. Yellow would have meant waiting on checks or review, or failed checks. Purple marks a merged pull request, and grey marks a draft or closed one.

**Engine cleanup.** This session is linked to several pull requests, so the label is a count. Its color comes from the open pull request that most needs attention. She presses `Space` to open the peek panel, which lists all three.

**Power-up design.** Because this session is blocked, its row shows the question it is asking. In the peek panel she reads `waiting 3m`. The session is 40 minutes old, counted from its start, but it has been waiting on her for only three. The question has numbered choices, so with the reply input empty she presses `2`, sees the choice filled in and presses `Enter`. Typing her own answer would have worked too. For an open question with a suggested reply showing, `Tab` would have filled in the suggestion for editing.